**Making Claude's responses cheaper, or its thinking deeper**

When a Claude API application needs lower cost or lower latency, the setting to turn down is effort, which shrinks the entire response along with its thinking. When Claude should think more often or in more depth, turn effort up and then use the prompt to steer the thinking. Effort lives at `output_config.effort` and governs the amount of work across the full response. Whether thinking blocks are used at all is a different question, answered by the `thinking` field.

```json
{
  "output_config": {"effort": "high"}
}
```